**PreCompact, UserPromptSubmit and SessionStart hooks in Claude Code**

PreCompact, UserPromptSubmit and SessionStart are hook events, the named points at which Claude Code runs hook commands. All three were added in July 2025. PreCompact came first, in version 1.0.48 on July 10, 2025. UserPromptSubmit followed in version 1.0.54 on July 19, 2025, a release that also added the current working directory to hook inputs. SessionStart, meant for new session initialization, shipped in version 1.0.62 on July 28, 2025.